Prompt caching in the Claude API works in two stages. The first request sent with caching enabled writes its content to the cache. Follow-up requests that carry the same content then read it from that cache, so Claude does not process it a second time. The speed and cost benefit therefore comes from the later requests, once the initial write has stored the content.